**Decision guide: which agents need changes before leaving release 0.20.0**

When a deployment of self-hosted Claude Managed Agents goes back from 0.20.0 by redeploy, meaning that the earlier release starts on the already migrated database, some 0.20.0 features have no support on the other side. Go through your agents and sessions with the questions below, and make every change while 0.20.0 is still running.

| Question | If yes | What happens otherwise |
| --- | --- | --- |
| Does the agent have a session advisor? | Remove the advisor from the agent. | The old release can't start sessions for that agent. |
| Is its `multiagent` type `multiagent_20261001`, with subagents? | Change the type to `coordinator`. | The old release refuses its sessions or drops its subagents. |
| Is the type `multiagent_20261001`, with no subagents? | Remove `multiagent` from the agent. | The agent keeps a type that the old release lacks. |
| Does a session use async tools? | Let it finish, then archive it. | Its turns can fail on the old release. |
| Do you have scheduled deployments? | You can leave them unchanged. | They don't run until you upgrade again. |

The first three rows are edits to agents, so check each agent separately. One agent can match both an advisor row and a `multiagent` row, and it then needs both edits.

The async tools row applies to sessions and has two parts in a fixed order. The session completes its work first, and archiving follows.

Scheduled deployments are the one item that calls for no edit. The cost is a gap: anything that depends on a schedule stays unrun for as long as the older release is in service.